A school librarian is deciding whether to point her staff toward a free-standing place to learn AI skills, and she wants to know whether its maker regards it as finished or as something still being built.

Anthropic answered that question about Claude Academy, its set of courses, tutorials and use cases for learning to use AI, in a post dated August 20, 2026. The company wrote: "We believe that Claude can be a tremendous learning partner, and we have big plans to fully realize that vision inside Claude Academy, but there's still a lot of work ahead of us."

For the librarian, the statement has three parts. The view of Claude as a learning partner is Anthropic's belief. The plans to realize it inside Claude Academy were, at that date, still plans. And Anthropic itself said much work remained. She can look at what exists at academy.claude.com.